An electronics startup's part-selection agent runs on `claude-opus-5-6` and sends copies of itself through long component datasheets. Looking at what the copies actually do, the developer sees page after page read to pull out voltage ranges and package sizes, all at the large model's rates.

Claude Managed Agents (beta) lets a multiagent session mix models, and reading-heavy delegation belongs on a cheaper one. Delegated research consists mainly of searching, reading and extracting, which consumes many input tokens but calls for little hard reasoning.

The fix is a second agent on a smaller current-generation model, Claude Haiku 5.5 or, when more judgment is needed, Claude Sonnet 5.6, added to the roster of agents the coordinator can delegate to. That worker's tokens are billed at its own model's rates. The datasheet reading moves to it, and Claude Opus 5.6 spends its tokens on planning the comparison, checking findings and writing the synthesis.